On his workstation, embedded-systems developer Kwame installs Claude's add-on for VS Code and learns that the build he received includes no Claude program for his platform. He already has a working `claude` binary that he installed separately, and he wants VS Code to launch that one.

The Claude Code VS Code extension handles this case with `claudeCode.claudeProcessWrapper`, a startup setting that names the executable used to launch the Claude process. It has no default value. When the extension build doesn't include a binary for your platform, you set it to a separately installed `claude` binary:

```json
"claudeCode.claudeProcessWrapper": "/opt/tools/claude"
```

The extension passes the path of its bundled binary to this executable as the first argument when a bundled binary is present. Setting the wrapper also changes other behavior; for example, terminal and tab access is unavailable.